**Finding a tool without knowing its name**

A phrase such as "calculate investment returns" or "I need to check the weather" describes a need and contains no tool identifier. Claude can still use such a phrase to discover tools in "Tool search with embeddings", a Claude Cookbook recipe written in Python with the model `claude-sonnet-5-5`. Exact names like `get_weather` are unnecessary in the query because matching is done on meaning, through embedding vectors. The technique that makes this possible is semantic tool search.